**Worked Example: Matching a Request to the Functionize MCP Plugin**

Suppose a tester has added the Functionize MCP plugin from the Claude marketplace on claude.com and writes to Claude: "Help me author a test in Functionize, then walk me through the Functionize agent session." The plugin's listing is enough to work out which of its parts this request concerns.

*Which skill is relevant?* The plugin ships with two skills, `functionize` and `functionize-prompting`. The description of `functionize` says it should be activated whenever the user mentions Functionize or the Functionize agent session. The tester's message mentions both, so it meets that stated condition twice.

*Is the request on that skill's subject?* It is. The `functionize` skill exists to operate and reference the Functionize Agentic Studio test platform and the conversational agent session that belongs to it.

*Does the request fall within the plugin's scope?* The listing says the bundled skills cover test authoring, session management, and agent-orchestration workflows. Writing a test fits the first of these, and working with the agent session fits the second.

*Where does the connection go?* The plugin links Claude to the hosted Functionize MCP server. It does this through the included connector, named Functionize, whose address is mcp.functionize.com.